Lin, a backend engineer at a publishing house, is writing typed error handling for calls that ask people to join the company's organization on Anthropic's Claude API. She needs to know what structured data accompanies each failure and what to name her types.

Every documented error in the organization Invites resource carries a `details` object, and each error code has its own details type. Inside that object, `error_code` appears again with the same value:

```
AlreadyMemberErrorDetails
  error_code: "already_member"
CannotInviteEmailsWithUnverifiedDomainsErrorDetails
  error_code: "cannot_invite_emails_with_unverified_domains"
EmailDomainNotAllowedErrorDetails
  error_code: "email_domain_not_allowed"
InviteAlreadyExistsErrorDetails
  error_code: "invite_already_exists"
```

Each type is tied to one fixed string, so Lin can define four types and choose among them by the `error_code` value. All four errors use HTTP status 400, which makes that string the thing that distinguishes one `details` object from another.